Many Claude API tool entries, such as bash or web search, carry both a `type` and a `name`. Desktop control is different: its entry omits `name`, and screen dimensions are left out too, because Claude's coordinates follow the pixels of whatever screenshots the application sends back. Individual actions can be turned off through a `configs` field on the same entry. The entry in question is the computer use toolset, shown here as the `tools` portion of a request:

```json
{
  "tools": [{ "type": "computer_toolset_20260801" }]
}
```